A sales rep is puzzled: the company's administrator announced that the AI assistant can now reach the team's shared tools, yet it cannot see anything in her own account. If the assistant is Claude Cowork, the explanation may be its two-gate model for connectors (MCPs), the links through which the agent reaches other systems. First, an admin enables each connector org-wide. Second, each user individually authorizes their own account, which is the step the rep would still need to take.

Anthropic Deputy CISO Jason Clinton describes this in his CISO's guide to agentic AI. There is also a per-role connector control: enabling a connector makes it available to everyone in that role, and groups from the identity provider (IdP) can be assigned to roles. Clinton notes that the admin's decision about which connectors to turn on is also the decision about which data the agent can reach.